Storage failure and recovery emails usually accompany the `external_storage.failed` and `external_storage.recovered` events of Claude API organization webhooks (beta). When a customer-owned storage bucket fails Anthropic's daily check or recovers, Anthropic writes to the organization members whose role lets them manage encryption keys, such as `admin`. Having an encryption key isn't a condition for getting these emails.